**Gateway errors are transient, so I can loop on them unconditionally, right?**

Not unconditionally. The Claude Compliance API does class 502, 503, 504 and 529 as transient, and the default response is exponential backoff, meaning a longer wait before each new attempt. Two things limit that default. First, when the `x-should-retry` response header is `false`, don't retry. Second, three cases are exceptions to the general rule: local sessions temporarily unavailable (local sessions are the ones that run on users' machines), a delete not run, and Security posture errors. A loop that ignores the header and these three cases is broader than the API's retry policy allows.